**Q: Someone helping me debug the Zoom Meeting SDK asked me to paste my inputs. I believe the SDK key is fine to include. Is it, and what else should I send?**

You're right about the key. The Meeting SDK triage intake in the partner-built Zoom plugin for Claude marks `sdkKey` as OK to share, while saying that secrets should be redacted. It asks for the exact values and formats of these inputs:

- `meetingNumber`, which should be digits only
- `passcode` / `password`
- `userName`
- `sdkKey`

The intake labels this step "Copy/Paste", so send what your code actually passes, with secrets removed. The same step also requests your server-side signature generation code and the payload fields it uses.